# Pull request: drop the `refund` tool once a ticket is escalated

**What changes.** Our Python helpdesk agent runs on Claude Opus 5.6 with message threads (beta), where the Messages API stores the conversation and continue requests send only new messages. After escalation the agent should lose its `refund` tool.

**Why a new thread.** `tools` and `system`, with any `cache_control` on them, are accepted on the create request only. We therefore send the full history from our own store in a fresh create request with the shorter tool list.

**Why we strip reasoning first.** Changing `tools` or `system` this way invalidates the `thinking` and `redacted_thinking` blocks already in the history on Claude Opus 5.6, and the create request can return a 400. The same holds on Claude Opus 5.5, Claude Sonnet 5.6, Claude Sonnet 5.5, Claude Haiku 5.5, Claude Fable 5.2, Claude Fable 5.1, Claude Mythos 5.2 and Claude Mythos 5.1. This filter removes every such block:

```python
def without_reasoning(messages):
    cleaned = []
    for m in messages:
        content = m["content"]
        if isinstance(content, list):
            content = [b for b in content
                       if b["type"] not in ("thinking", "redacted_thinking")]
        cleaned.append({**m, "content": content})
    return cleaned
```

**Accepted cost.** Claude Opus 5.6 answers the escalated turns without its earlier reasoning.

**Reviewer question: could we set `tool_choice` on a continue request instead?** No. `tool_choice` is fixed within a thread, along with `model`, `thinking`, `context_management`, `output_config`, top-level `cache_control`, the set of `anthropic-beta` values, the `skills` in `container`, and `mcp_servers` except each server's authorization token. Changing any of them gets a 400 `thread_fingerprint_mismatch` that names the fields, and the remedy is again a create request with the full conversation.